# Worked Example: One Deployment, From Missing Arguments to Recovery

This walkthrough strings together four separate templates for Claude Code slash commands. All four come from the advanced-workflows reference in the command-development skill of plugin-dev, a plugin in Anthropic's claude-plugins-official repository.

**The user supplies no arguments.** The command's frontmatter reads `argument-hint: [environment] [version]`, and its body uses shell-style defaults, so the deployment resolves to version latest in the staging environment:

```markdown
Deploying ${2:-latest} to ${1:-staging}...
```

**The command checks for another deployment.** Following the Workflow Locking pattern, it tests `if [ -f .claude/deployment.lock ]`. Had the lock file existed, the command would have reported a deployment already in progress, advised waiting or running `/deployment-abort`, and exited. No lock exists in this run, so the command creates one and proceeds.

**The tests fail.** The Graceful Failure pattern runs the tests through bash execution and inspects the exit status:

```markdown
!`npm test`

if [ $? -ne 0 ]; then
  ERROR: Tests failed

  Options:
  1. Fix tests and retry
  2. Skip tests (NOT recommended)
  3. Abort deployment
```

The command waits for the user's answer before doing anything else, and its build step continues only if the test step succeeded.

**The workflow is interrupted.** A resume command built on the Workflow Recovery pattern, with `allowed-tools: Read`, loads the state file `.claude/plugin-name-workflow.local.md`. It shows the start time, the environment and the last completed step, then asks whether to resume from the last step, restart from the beginning, or abort and clean up. The user resumes.

**The deployment completes.** A completion command runs `rm .claude/deployment.lock`, which lets the next deployment start.